**Why the IAM role names matter in an EFS bucket setup**

Anthropic reaches an Enterprise Frontier Safeguards (EFS) customer-held Amazon S3 bucket through seven IAM roles: ingest, read, maintenance, media-erasure, verify, transcripts and review. The Terraform setup always creates the full set, even when some go unused, so that changing what the bucket keeps later requires no update. Each role is narrow. The transcripts role can write, list and permanently delete under `transcripts/` but has no way to read a transcript. The review role can neither read transcripts nor write, change or delete your responses.

Every role name carries a 20-character digest, computed from the organization ID, the user profile ID when one is set, and the bucket name:

```hcl
role_digest = substr(sha256("${local.external_id}/${var.bucket_name}"), 0, 20)
```

Three rules follow from this naming.

First, the inputs are fixed after the first apply. Altering `organization_id` or `user_profile_id` makes a later apply stop. Forcing it through replaces the roles, and once "Test setup" has passed, Anthropic then loses its route to the bucket. Reapply with the same region and values. The only exceptions are `review_expiry_days` and, when Anthropic gives a new number, `transcripts_expiry_days`. The bucket configuration, bucket policy, key policy, roles and role policies are otherwise not to be edited.

Second, the file is unsafe in a directory where an older file was applied. When the role names in the Terraform outputs have no digest, as with `anthropic-efs-ingest`, an apply would delete those roles and cut Anthropic off. Leave them untouched and contact Anthropic.

Third, the prefix is reserved. The bucket policy turns away any role named `anthropic-efs-…` unless it lives in the bucket's own account, has no path, and continues with the digest and a hyphen. A role of yours that needs the bucket, including the one running Terraform, must avoid `anthropic-efs-` in both name and path.